Picture an organization with $50 USD of purchased credits and a fresh $200 USD monthly credit from Claude Ultra. Its Claude API requests reduce the $200 USD before they reduce the $50 USD. This reflects the order in which the Claude Console organization's credits are applied: those included with a Max, Ultra, or Team plan come ahead of purchased ones.